What a company has reported and what analysts expect come from different tools in the LSEG Financial Analytics Plugin. Historical fiscal year figures from the income statement and balance sheet are supplied by `qa_company_fundamentals`. Forward-looking estimates of earnings per share (EPS), revenue, EBITDA and dividends per share (DPS) arrive with the number of analysts, their dispersion and the high/low range. The LFA MCP Server serves these IBES consensus estimates through `qa_ibes_consensus`.